**`allowedMcpConfigFlagServers` managed setting**

`allowedMcpConfigFlagServers` is a Claude Code managed setting added in version 2.1.359 on January 5, 2027. It applied when `disableSideloadFlags` was set. In that situation, it let an app such as Xcode start Claude Code with an MCP (Model Context Protocol) server that an admin had listed.